**How long is the grace period after a certificate authority is revoked on a Claude Enterprise MCP tunnel? I'd like to schedule the switchover inside it.**

There is no grace period to schedule around. Revoking a certificate authority (CA) takes effect at once, and any install of the tunnel stack that still uses that CA starts failing requests immediately. Those failures continue until one of two things happens: an Owner adds the CA again, or you replace the CA on the affected install.

Do the checking before the revocation. Print the CA fingerprint on each install and compare it with the entries under **Certificates** on the tunnel's page to see whether the CA is still in use. On a release before 3.0.0, ask your Anthropic account team for the fingerprint, and revoke no certificate until you have it.